**Three jobs and the PR filters behind them**

Porting a change to another branch only after a maintainer asks for it takes one condition: labels include `needs-backport`. Running while a PR remains a draft takes is draft set to `true`. Routing authentication work to a focused reviewer takes two conditions, base branch `main` and a head branch that contains `auth-provider`, and both must match. All three are built from pull request filters on the GitHub trigger of a cloud scheduled task in Claude Code, a research preview feature that earlier went by the name routine.